`asyncio.run(main())` is how a script using Claude's Python Agent SDK gets its async code running. Fragments with `async for` or `async with` belong inside `async def main(): ...`, and the last line calls it. This example sets a system prompt and a permission mode in `ClaudeAgentOptions`, then prints every message that `query()` yields:

```python
import asyncio
from claude_agent_sdk import query, ClaudeAgentOptions


async def main():
    options = ClaudeAgentOptions(
        system_prompt="You are an expert Python developer",
        permission_mode="acceptEdits",
    )

    async for message in query(prompt="Create a Python web server", options=options):
        print(message)


asyncio.run(main())
```